An agent on Claude Haiku 4.5 that rewrites a company wiki sometimes wraps up with pages still untouched. Its harness, the program running the agent loop, compacts the conversation automatically, so there was no need to stop.

Current Claude models, including Claude Haiku 4.5, might try to bring work to a close near the context limit. If the harness compacts context or allows saving it to external files, as Claude Code does, consider saying so in the prompt:

```text
Your context window will be automatically compacted as it approaches its limit, allowing
you to continue working indefinitely from where you left off. Therefore, do not stop
tasks early due to token budget concerns. As you approach your token budget limit, save
your current progress and state to memory before the context window refreshes.
```

With that information, Claude can behave according to how the harness really works.